"Memory and dreaming for self-learning agents" is a session from Code with Claude, listed on claude.com with a recording to watch. Its subject is how two things, memory and dreaming, turn Claude Managed Agents into self-learning systems. The session walks through design considerations for memory architectures. It also covers dreaming, which its description presents as verifying and enriching memory between sessions.